**How to lower the cost of an agent built with Claude**

1. **Choose a starting model, then step down.** Claude Opus 5.6 is the place to begin for most workloads. From there, try a lower effort level, or move to a lower-cost model: Claude Sonnet 5.6 or Claude Haiku 5.5. Judge each option by its cost per completed task.

2. **Cache repeated context.** Prompt caching cuts the cost of context that is sent again. As an illustration, a one-hour Claude Managed Agents session on Claude Opus 5.6 with 50,000 input tokens and 15,000 output tokens costs $0.58 USD: $0.20 for input, $0.30 for output and $0.08 for runtime. When 40,000 of the input tokens are cache reads, they cost $0.008 at 0.05x the model's $4/MTok input rate, and the session comes to $0.428 USD. The 0.05x figure is the one for Claude Opus 5.6, and cache read prices vary by model.

3. **Batch work that can wait.** The Batch API suits tasks that aren't time-sensitive. Its discount is unavailable for Claude Managed Agents sessions, which are interactive and stateful and have no batch mode.

4. **Watch consumption.** Tracking token use shows where further optimization is possible. The Claude Console provides usage tracking, and billing is based on actual monthly usage. Payments are made in USD, with credit card and invoicing options available.